**How to Poll One Hour of Compliance API Activity with cURL**

This procedure reads a fixed time window from the Claude Compliance API Activity Feed, a pattern called window polling.

**1. Check the key.** Use a Compliance Access Key or an Admin API key with the `read:compliance_activities` scope. The example keeps a Compliance Access Key in `ANTHROPIC_COMPLIANCE_ACCESS_KEY`.

**2. Pick the bounds.** The lower bound goes in `created_at.gte` and the upper bound in `created_at.lt`. Keep the upper bound at least 1 minute behind the current time, so that every activity inside the window is already queryable.

**3. Send the GET request.**

```bash
curl --fail-with-body -sS -G \
  "https://api.anthropic.com/v1/compliance/activities" \
  -H "x-api-key: $ANTHROPIC_COMPLIANCE_ACCESS_KEY" \
  -H "anthropic-version: 2026-10-21" \
  --data-urlencode "created_at.gte=2026-04-20T07:00:00Z" \
  --data-urlencode "created_at.lt=2026-04-20T08:00:00Z" \
  --data-urlencode "limit=5000"
```

The value `limit=5000` asks for the largest page that the feed allows.

**4. Inspect `has_more`.** A value of `true` means the hour might hold more than one page of activities. To continue inside the window, take `last_id` from the response and send it as `after_id` on the next request, repeating until `has_more` comes back `false`. Pass the cursor value along as received, since cursors are opaque and must not be parsed. The other remedy is to query a shorter time range.

**5. Advance to the next window.** The old upper bound becomes the new lower bound. After the request above, the next run uses `created_at.gte=2026-04-20T08:00:00Z`, and the two windows meet with neither a gap nor an overlap.